**Q: Booking app here. The passenger count has to be an integer, but I got the word "two" in a tool call. Fix?**

Turn on strict tool use by setting `strict: true` on that tool's definition in your Claude API request. For a booking system that needs `passengers: int`, the outcomes differ like this:

- Without strict mode, Claude might provide `passengers: "two"` or `passengers: "2"`. Both are strings, so neither is the type your code expects.
- With `strict: true`, the response contains `passengers: 2`.

Strict mode makes the tool's input follow the JSON Schema in `input_schema`. It works on supported models such as `claude-opus-5-6`, and the type guarantee applies when the response's stop reason is `tool_use`.